To judge whether people are actually using Claude after a Claude Enterprise launch, an organization can compare its numbers with three suggested targets. The Admin Dashboard should show 70% of licensed seats active each week. Usage Analytics should show each user sending 25 or more messages weekly. Feature Analytics should show that 40% of active users have adopted Projects and Artifacts. Anthropic groups these three measures (Weekly Active Users, Messages per User per Week and Feature Adoption) under the Activity metric category.